Before his team spends weeks tailoring Claude to their review process, a consulting firm's engineering lead wants to know who would own the result and whether it would be stuck inside one application.

Anthropic's answer concerns plugins, which it says turn Claude into specialized agents for every role and department. In its February 24, 2026 announcement about Cowork, Anthropic described plugins as "simple, portable file systems that you own." The customer therefore owns the plugin, and it is not tied to a single place of use: plugins work across Cowork and anything built on the Claude Agent SDK. Anthropic says this portability makes it easy to create private plugin marketplaces, both across teams and with industry experts. For the engineering lead, a plugin his team builds could serve colleagues working in Cowork as well as an agent that his developers build on the Claude Agent SDK.